**Pairing session: why a computer use executor needs a `failed` flag**

Ines and Marek were reading Python code that runs calls from Claude's computer use toolset (`computer_toolset_20260801`, Claude API, Claude Opus 5.5). In it, `handle_computer_action(name, tool_input)` is the application's function that performs one action.

```python
NOT_EXECUTED = "Not executed: an earlier computer action in this turn failed."


def process_tool_calls(response: Message) -> list[ToolResultBlockParam]:
    tool_results: list[ToolResultBlockParam] = []
    failed = False
    for block in response.content:
        if block.type != "tool_use" or block.toolset_name != "computer":
            continue
        result: ToolResultBlockParam = {
            "type": "tool_result",
            "tool_use_id": block.id,
            "toolset_name": "computer",
        }
        if failed:
            result["content"] = NOT_EXECUTED
            result["is_error"] = True
        else:
            try:
                result["content"] = handle_computer_action(block.name, block.input)
            except Exception as err:
                result["content"] = f"Error: {err}"
                result["is_error"] = True
                failed = True
        tool_results.append(result)
    return tool_results
```

**Marek:** Couldn't we `break` inside the `except` and delete the flag?

**Ines:** Breaking would stop execution, which is right, but it would also leave the later blocks without results. Each one still needs an answer.

**Marek:** Then why not run them and report what happens?

**Ines:** A turn often holds several actions, called a batch. Claude Opus 5.5 plans them assuming each earlier step works. We go in response order, and after the first failure nothing more is executed.

**Marek:** So the flag begins as `False`, and the `except` branch does three things.

**Ines:** Yes. It writes `f"Error: {err}"` into `content`, marks `is_error` as `True` and flips `failed`. Every block after that receives the halt text, "Not executed: an earlier computer action in this turn failed.", also with `is_error` set to `True`.

**Marek:** And the dictionary is built above the `if` on purpose?

**Ines:** It guarantees that `"type": "tool_result"`, the `tool_use_id` and `"toolset_name": "computer"` appear on all three outcomes: success, failure and skip.